The full key string does not appear in the example 200 response of Update API Key, the beta Claude API endpoint that modifies an organization's key through `POST /v1/organizations/api_keys/{api_key_id}`. What the example displays is an abbreviated value, `sk-ant-api03-R2D...igAA`, with the middle replaced by three dots. The field of the returned `BetaAPIKey` object that holds this abbreviated value is named `partial_key_hint`.